**`updatePrompt()` in the document-critique template**

`updatePrompt()` builds the copyable prompt in the document-critique template of Anthropic's playground plugin. With no approved suggestions and no comments, it shows a placeholder. Otherwise the prompt opens with "Please update [DOCUMENT] with the following changes:" and lists approved items under "## Approved Improvements", each as its bold `lineRef` plus the suggestion text. A trimmed comment, when one exists, follows "→ User note:".

```javascript
function updatePrompt() {
  const approved = state.suggestions.filter(s => s.status === 'approved');
  const withComments = state.suggestions.filter(s => s.userComment?.trim());

  if (approved.length === 0 && withComments.length === 0) {
    // Show placeholder
    return;
  }

  let prompt = 'Please update [DOCUMENT] with the following changes:\n\n';

  if (approved.length > 0) {
    prompt += '## Approved Improvements\n\n';
    for (const s of approved) {
      prompt += `**${s.lineRef}:** ${s.suggestion}`;
      if (s.userComment?.trim()) {
        prompt += `\n  → User note: ${s.userComment.trim()}`;
      }
      prompt += '\n\n';
    }
  }

  // Additional feedback from non-approved items with comments
  // Rejected items listed for context only
}
```